A headline figure that is surprising or extreme, such as 3x normal volume or a record deal, is the only case in which a stat card on the deal flow digest slide may show color, and then only as a small dot or underline beside that one number. The card itself is always very light gray `F5F5F5` inside a thin light-gray `D0D0D0` border, without shadow or colored fill. This card styling comes from S&P Global's funding-digest skill in the anthropics/financial-services repository.